Any Claude model on Microsoft Foundry can have its web searches and page fetches held to chosen hosts, or kept away from others, with Available rather than Beta status. The developer adds `allowed_domains` or `blocked_domains` to the request's `web_search` or `web_fetch` tool. Foundry has no Managed Agents listing for these web domain restrictions, so the one listed way to apply them there is the Messages API.